**Q: I assumed the setup interview in the privacy-legal plugin (claude-for-legal) is a one-time thing for the day you install it. Is that the only time it applies?**

No, the first run is only one of its uses. In Anthropic's claude-for-legal repository, the privacy-legal plugin's `cold-start-interview` skill is also meant for cases where CLAUDE.md, the plugin's practice profile file, is missing or still contains placeholders. It applies as well when you ask for setup in plain words, with requests such as "set up the privacy plugin", "onboard me" or "configure privacy". And it is the skill to use later on, when you want to re-run the interview or re-check which integrations are available.